**Q: How do I get all our Claude Enterprise access groups over the API? And just one of them?**

The Claude API's beta Organization endpoints call these RBAC Groups, where RBAC stands for role-based access control. Two GET requests cover what you need:

```
GET /v1/organizations/rbac_groups
GET /v1/organizations/rbac_groups/{rbac_group_id}
```

The first, List RBAC Groups, returns the RBAC Groups in the Claude Enterprise tenant. The second, Get RBAC Group, retrieves a single group by ID, which you put in place of `{rbac_group_id}` in the path. Use the list call to see the tenant's groups and the by-ID call when you already know which group you want.